An engineering director at a manufacturing company guards her calendar closely. Before she commits time to a vendor webinar, she asks who will be talking, since she wants to hear from practitioners and from other organizations that have already deployed the technology.

For Anthropic's webinar series "Claude in Production: Executive Briefings," the lineup comes from three groups. Anthropic says the speakers are "the people who do the work": its security and product leaders, its researchers, and guests from customers and partners. The director would therefore hear both from Anthropic staff and from people outside Anthropic whose organizations use Claude or partner with the company. The series covers what it takes to run Claude safely at enterprise scale and is aimed at technology and security leaders.